A backend developer at a tutoring company has an account ID, a client ID and a client secret for Zoom, and no idea how to turn them into the credential his live event listener needs.

The Zoom plugin's WebSocket guide, in Anthropic's knowledge-work-plugins repository, shows the exchange. It sends a POST to `https://zoom.us/oauth/token` with the form parameters `grant_type=account_credentials` and `account_id`. The request carries a `Content-Type: application/x-www-form-urlencoded` header and an `Authorization: Basic` header holding the base64-encoded `clientId:clientSecret`. The result is a Server-to-Server OAuth access token.

```javascript
const axios = require('axios');

const credentials = Buffer.from(`${clientId}:${clientSecret}`).toString('base64');

const response = await axios.post(
  'https://zoom.us/oauth/token',
  new URLSearchParams({
    grant_type: 'account_credentials',
    account_id: accountId
  }),
  {
    headers: {
      'Authorization': `Basic ${credentials}`,
      'Content-Type': 'application/x-www-form-urlencoded'
    }
  }
);
```

The client ID and secret travel in the header, while the account ID travels in the form body.